**Frontmatter's finished for my Agent Skill. Where do the actual steps for Claude go, in another YAML field?**

They go in ordinary Markdown, after the closing `---` of the frontmatter in the same `SKILL.md` file. The standard template for an Agent Skill looks like this:

```markdown
---
name: your-skill-name
description: Brief description of what this Skill does and when to use it
---

# Your Skill Name

## Instructions
[Clear, step-by-step guidance for Claude to follow]

## Examples
[Concrete examples of using this Skill]
```

The body opens with a top-level heading that carries the Skill's name. Your steps belong under `## Instructions`, written as clear guidance that Claude can follow in order. `## Examples` comes next and holds concrete cases of the Skill in use.